A streaming loop pointed at `claude-sonnet-5-6` sits silent for a while and only then prints the summary of Claude's thinking. That delay is how streamed thinking summaries behave on Claude Sonnet 5.6, and Claude Opus 5.6 acts the same way: the Claude API sends the summary once the model has finished reasoning, not while it reasons. The `"display": "summarized"` setting is working as intended. An application on either model that wants to display status through that gap can use thinking titles.